An agent built with the Python Agent SDK can refer to the default set of tools that Claude Code uses through a small two-key dictionary. One key marks the value as a preset, and the other names the preset as `claude_code`, spelled with an underscore. The SDK's type for this dictionary shape is the `TypedDict` called `ToolsPreset`.

```python
{"type": "preset", "preset": "claude_code"}
```